**Driving an old dental scheduling program with a new model**

A clinic group's booking software has no API, so a developer lets Claude operate it on screen. The integration runs Claude Haiku 5.5 on Amazon Bedrock with the `computer_20251124` tool. He wants to try Claude Sonnet 5.6 and plans to change only the model ID.

That change alone gives a 400 error. Claude Sonnet 5.6 supports computer use through the `computer_toolset_20260801` toolset, and it rejects every earlier version of the computer use tool. For code moving from Claude Haiku 5.5 or Claude Sonnet 5.5, Amazon Bedrock is the affected platform, because those two models accept `computer_20251124` there.

He needs to swap the tool for `computer_toolset_20260801`, drop the old tool's beta header, and update the request and agent loop, since the toolset lets Claude send several actions in one turn.